"If we did not evolve our delivery model from labor-intensive execution to AI-augmented service, our ability to keep investing in higher-value work for clients would erode." The speaker, Amedeo Guffanti, was describing the tightening economics of labor-heavy delivery. A second outside pressure arrived at the same time: customers were finding brands through generative AI engines in place of traditional search, and clients lacked an established measure of their visibility there. Guffanti is Global Managing Director of the Activation Business Line at JAKALA, which faced both pressures before adopting Claude.